Interleaved thinking (reasoning between tool calls) on the Claude API is available in both the Messages API and Managed Agents for these models:

* Claude Fable 5.2, 5.1 and 5
* Claude Mythos 5.2, 5.1, 5 and Claude Mythos Preview
* Claude Opus 5.6, 5.5, 5, 4.8, 4.7 and 4.6
* Claude Sonnet 5.6, 5.5, 5 and 4.6
* Claude Haiku 5.5

Claude Opus 4.5 and Claude Haiku 4.5 have the feature in beta, through the Messages API only, and they need the deprecated extended thinking.